**Q: How does the Tres commit skill know I'm logged in, and what if I'm not?**

Step 1 of tres-data-collection-commit, a skill in the TRES Finance plugin for Claude Code, has Claude call the TRES MCP tool `get_viewer`. That call verifies that you are authenticated to Tres and returns the `orgName`, which Claude notes. The org name appears later in the confirmation summary, so you can see which org the commit (the on-chain data collection run) will run against. If `get_viewer` fails, the skill has Claude tell you that the TRES MCP is not connected and ask you to connect it before continuing.